A team lead needs to tell a client when a peer valuation spreadsheet can be ready and wants a basis for the estimate. The comps-analysis skill in Anthropic's financial-services repository lays out a six-step workflow with a time estimate for each step. Setting up the structure takes 30 minutes, covering headers, cell formats, units and date references. Gathering data is the longest step at 60-90 minutes. Building formulas takes 30 minutes, and adding statistics takes 15 minutes. Quality control takes another 30 minutes, and documentation closes the process in 15 minutes. These figures are the skill's own estimates. The lead can block out the steps in that order, leaving the most room for data gathering.